**Sunset Boulevard: a warm theme in the theme-factory skill**

Anthropic's anthropics/skills repository on GitHub holds skills for Claude. A skill is a folder of instructions, scripts and resources that Claude loads dynamically to improve its performance on specialized tasks. One of these folders is theme-factory, and among its theme files is `skills/theme-factory/themes/sunset-boulevard.md`, which defines a theme called Sunset Boulevard.

The file describes Sunset Boulevard as "a warm and vibrant theme inspired by golden hour sunsets." It calls the theme perfect for energetic and creative presentations.

Four named colors make up the palette, each given as a hex code:

- Burnt Orange, `#e76f51`
- Coral, `#f4a261`
- Warm Sand, `#e9c46a`
- Deep Purple, `#264653`

Typography in Sunset Boulevard pairs a serif face with a sans-serif one. Headers are set in DejaVu Serif Bold, while body text is set in DejaVu Sans. Both faces carry the DejaVu name, so the contrast between a heading and the paragraph beneath it comes from the serif and bold styling of the header against the sans-serif running text.

A reader who opens the file therefore finds a short specification: a one-sentence description of the mood, a palette of four colors, two typefaces and a list of suitable uses.